The discovery extraction reference of the proposal-builder skill, in Anthropic's Small Business plugin, makes a claim about written assumptions in proposals. Its example is a customer-visible line with a priced contingency: "This quote assumes roof access by existing ladder. If a crane or lift is required, add USD 1,800." The reference claims that this sentence "has saved more margin than any pricing refinement," and gives as its reason that the sentence converts a dispute into a pre-agreed line item.